CLAUDE.md should stay under one page in length. Claude Code reads the entire file at the start of a session, so every line in it occupies context. A stale entry, such as a convention the team no longer follows, takes up that context and gives nothing back. The file holds a team's conventions, commands, architecture and common mistakes.